**Rerunning MCP tunnel setup on Docker Compose with no setup token**

Not holding a setup token for the correct tunnel doesn't block a domain or ID fix on a Claude Enterprise MCP tunnel whose server certificate setup issues. On Docker Compose, you then run nothing more than `docker compose run --rm -T setup`. Order and timing matter: setup runs on the first host right after the stored domain has been removed there. The removal is `sudo rm data/tunnel-domain`, issued from the deployment directory. Skip both commands if the wrong value is on an added host alone.